Reasoning and reply arrive as different block types in one `content` list, so Python code can collect them apart: `block.thinking` holds the former and `block.text` the latter.

```python
import anthropic

client = anthropic.Anthropic()

response = client.messages.create(
    model="claude-haiku-4-5",
    max_tokens=16000,
    thinking={"type": "enabled", "budget_tokens": 10000},
    messages=[
        {
            "role": "user",
            "content": "Split a $94 bill three ways with an 18% tip.",
        }
    ],
)

thoughts, answers = [], []
for block in response.content:
    match block.type:
        case "thinking":
            thoughts.append(block.thinking)
        case "text":
            answers.append(block.text)
```

The `thinking` argument in this Claude Messages API call to Claude Haiku 4.5 enables extended thinking, a deprecated mode that fails with a 400 error on Claude 4.7 and later.